Turning thinking off is impossible on Claude Opus 5.5, Claude Opus 5.6 and Claude Sonnet 5.6. A Claude API request that tries `{ type: "disabled" }` gets a 400 whatever the effort setting, and one that sets a thinking budget (`budget_tokens`) is rejected the same way. Two interchangeable options remain for Ruby SDK callers: drop the argument entirely, or pass the adaptive value for `thinking`.

```ruby
thinking: { type: "adaptive" }
```